General counsel at a software group is sorting out who is bound when one subsidiary sends code to Claude for Legal, given that a parent company and two sister companies sit in the same family. The project's Individual Contributor License Agreement v2.2 defines "You" as the copyright owner, or the legal entity authorized by the copyright owner, that is making the agreement with Anthropic, PBC. For legal entities, the one making a Contribution is grouped with all other entities that control it, are controlled by it, or are under common control with it, and together they are considered a single Contributor. If the parent controls the subsidiary and the sister companies are under that same control, all four count as one Contributor.